**How to get started with august Digital Twins in Claude**

These steps follow the setup that august describes in its Claude marketplace listing. august builds digital twins, which it describes as trained on your own data to respond as each of your users would.

1. **Create a workspace if you have none.** Ask Claude to "set me up on august". According to the listing, Claude creates the workspace on the spot. You give it a name and pick your vertical.

2. **Connect your data.** Once the workspace exists, connect your data and let august build twins from your user data.

3. **Interview a single twin.** The listing suggests these starter prompts, each addressed to one twin:
   - "Ask a power user what almost made them cancel last month"
   - "Ask my support lead’s twin what is eating their week"
   - "How would a skeptical new signup describe what we do after five minutes?"

4. **Ask a group.** Two further suggested prompts address many twins at once:
   - "Run a focus group on our new onboarding flow and show me where the segments disagree"
   - "Survey trial users on the one feature they went looking for and could not find"

Segments, the groups of users that a survey can be sent to, have their own tools in the connector: `create_segment`, `get_segment`, `get_segment_members`, `list_segments` and `archive_segment`. The connector also has two organization tools, `create_organization` and `list_organizations`.